**Q: Our researchers use the Claude Science plugin in chat and Cowork every day, yet the `science` line in our cost report looks small. Where did the spend go?**

It may be under another product. In the Claude Enterprise cost report, `GET /v1/organizations/analytics/cost_report`, the product value `science` is Claude Science. Use of the Claude Science plugin in chat and Cowork, however, can be reported under `chat`, `cowork` or `chat_cowork_unified` instead. The last of these is Chat and Cowork unified, Cowork's features inside claude.ai chat. The `science` rows from `group_by[]=product` therefore may not include plugin use.

The endpoint is legacy, is available on Claude Enterprise plans, and needs a key with the `read:analytics` scope. New integrations should use `GET /v1/organizations/analytics/cost`.